# How to equip a clinical operations team with Claude for Life Sciences

Claude for Life Sciences covers clinical operations and regulatory affairs as well as R&D. It connects Claude to the data sources, tools and systems that these teams use daily, with the aim of removing the need to toggle between platforms and of speeding the path from discovery through approval while preserving rigor and traceability. The steps below match connectors, which link Claude directly to outside platforms, to a clinical team's needs.

1. **Connect the team's own trial data.** Medidata provides clinical trial solutions, and its connector links Claude to an organization's Medidata platform data.

2. **Add the registry of studies.** The ClinicalTrials.gov connector gives Claude the NIH/NLM registry of 500,000+ clinical studies. Use it to search trials, analyze endpoints and support research operations.

3. **Include pathology if the research involves slides.** The Owkin connector powers Pathology Explorer, an AI agent from Owkin that converts H&E pathology slides into queryable insights. Clinical research is one of its purposes, alongside drug discovery and development.

4. **Bring in everyday workplace tools.** Claude also includes connectors to workplace and productivity platforms, among them Microsoft 365, Gmail, Google Drive, Box, Databricks and Slack.

5. **Fill remaining gaps with a custom connector.** Users can add custom connectors to link Claude directly to the other tools and data sources that matter most to their workflows.

Steps 1 and 2 serve different questions. Medidata is the connector for the organization's own platform data, while ClinicalTrials.gov is the one for searching the registry.